Late in the day, a research engineer named Sam notices that one job in his lab's Claude environment was started by mistake. He wants to shut down that single job and has both its identifier and the identifier of the environment.

The Claude API beta reference calls such a job a work item, and the endpoint that ends one is Stop Work:

```
POST /v1/environments/{environment_id}/work/{work_id}/stop
```

This request stops a work item, initiating graceful or forced shutdown. Sam fills in `{environment_id}` with the environment that holds the job and `{work_id}` with the work item to stop. The `/stop` suffix is what selects the shutdown. A `POST` request to the same path without that suffix is a different operation, Update Work Item, which updates the item's metadata with merge semantics.